A QA lead asks how anyone will know that a ported application behaves like the old one, given that most of his tests import internal modules. The Claude Code Migration Kit calls the thing that answers this a judge, and it requires one before Step 1 (creating the map and the rules). Its reasoning is short: "No judge, no exit condition."

An existing test suite serves as the judge if it hits the public surface or already lives in a third language, and it is then carried into Step 6, matching behavior. His suite fails that condition, because it imports internals that die with the old language. In that case he runs `prompts/00b-judge-setup.md` to build a portable parity harness. Before any translation, he validates the harness against the original code and also against deliberately broken code.